`_state.json` stores, as `perf_fields`, the side-channel metrics picked while setting up an eval with `/claude-api build-eval`, the workflow for building an eval of a Claude-powered app. Side-channel metrics are per-case measurements besides output quality, such as latency or refusals. Each picked metric is displayed as a column in two places: the report's full viewer and hillclimb's status table. A metric that was left unpicked appears in neither.